Updates and deletes each have their own way to be made conditional on a content hash in Claude Managed Agents memory stores (public beta). An update of a memory, a stored text file, takes a `precondition` of type `content_sha256`. A conditional delete uses a different name: pass `expected_content_sha256` to `memories.delete`. The Python SDK version reads the memory and then supplies its hash:

```python
mem = client.beta.memory_stores.memories.retrieve(memory_id, memory_store_id=store.id)
client.beta.memory_stores.memories.delete(
    mem.id, memory_store_id=store.id, expected_content_sha256=mem.content_sha256
)
```